A new teammate, Lucía, inherits a Claude Code plugin and finds commands loading from a folder that the manifest never mentions. She wants to know where Claude Code looks, and in what order.

Loading begins with the default locations, which Claude Code scans first: `./commands/`, `./agents/`, `./skills/`, `./hooks/hooks.json` and `./.mcp.json`. After that it scans the custom paths given in the manifest, `plugin.json`: paths from the `commands` field, paths from the `agents` field, and files from the `hooks` and `mcpServers` fields.

Her manifest contains this:

```json
{
  "commands": "./custom-commands"
}
```

Claude Code therefore scans `./commands/` during the default pass and reaches `./custom-commands` afterwards. The unlisted folder she noticed was `./commands/`, a standard location that needs no entry in the manifest.